Kwame writes grant reports at a nonprofit whose Claude for Word connects through Microsoft Foundry. He has a reusable package that he used to load into Claude for report work, plus a data file he wants Claude to crunch by running a script.

The first wish is covered by skills. Through a third-party platform, the Claude Office add-ins support three kinds: built-in skills, skills the admin provides, and skills users upload. Kwame can upload his own.

The second runs into a limit. File uploads work through a third-party platform, but uploaded files aren't available to code execution, even where his connection offers code execution. He can attach the file, though a script run through code execution won't be able to use it. These rules also apply to members of an organization that manages the add-in from the Enterprise Admin Console.